**A text-only Claude conversation ran fine on a message thread until the user attached a screenshot. Then: 404 `thread_not_found`. Coincidence?**

Probably not. With message threads (Messages API beta, header `message-threads-2026-08-12`), a continue request can fail when the new messages add something the stored conversation can't take, and the first image in a conversation that had none is an example.

Other causes of the same error include:

- The thread expired, which happens 5 minutes after its last request.
- The API didn't store the previous turn, for example because a fallback model wrote it or because it ended in a tool call cut off by `max_tokens`.

The error doesn't say which cause applies. To recover, send the whole conversation, image included, from your own copy in a new create request with `system` and `tools`.